A mobile developer keeps his app in one folder and a shared design-token library in a sibling folder. He started Claude Code in the app folder and has been pasting library files into the chat by hand so that Claude can read them.

The Claude Code command `/add-dir <path>` replaces the pasting, because it adds another working directory for file access. The path argument is required:

```
/add-dir ../design-tokens
```

He can type just part of the path to see matching directory suggestions, then press `Tab` to accept one.

Two limits matter. Most `.claude/` configuration isn't discovered from the added directory, so he should not expect everything in the library's own `.claude/` folder to take effect. Also, most network paths, such as `\\server\share`, can't be added, so he should not count on adding a copy of the library that lives on the office file share.